**Q: I practice in tribal court. I assume the ip-legal plugin will make me pick whichever category is closest and fill in the standard template?**

It won't. The `cold-start-interview` skill of the ip-legal plugin, in Anthropic's claude-for-legal repository, names tribal court among the practices its categories may miss, along with international arbitration, public international law, amicus-only work, academic consulting, pro bono panels, military justice and maritime. For these, Claude invites you to describe the practice in your own words, builds the profile from that free-form description, and flags which template fields were filled, adapted, or left empty because they don't apply. The skill gives its reason this way: "A profile built from a forced fit is worse than a sparse profile built from what's actually true."